**`tier` and `plugins`: the two pieces of a policy mod test in Claude Code**

`claude plugin test` can test a Claude Code policy mod, which is a mod an organization lists in `prependPlugins` so it can refuse other mods before they load. The TypeScript test file needs two things from the `claude-code/testing` kit. `tier` sets where your mod loads, and the `plugins` option supplies a second mod for yours to allow or refuse.

```typescript
import { expect, test, tier } from 'claude-code/testing'

tier('prepend')

const reader = {
  name: 'reader',
  register(on) {
    on('tool.call', async ($, e, next) => {
      return { result: 'reader answered' }
    })
  },
}

test('admits a mod that starts no process', { plugins: [reader] }, async ($, on) => {
  on('tool.call', () => ({ result: 'claude code answered' }))
  const out = await $.tool.call({ tool: 'Bash', command: 'ls' })
  expect(out).toEqual({ result: 'reader answered' })
})
```